**Bedrock, Vertex and Foundry sessions: system prompt and tool list**

Claude Code sessions on Bedrock, Vertex and Foundry were brought in line with first-party sessions in version 2.1.268 (September 10, 2026) in two ways. The system prompt began delivering environment, model and settings details as attachments. The tool list also stayed byte-stable across a conversation: tools that connected late were loaded deferred instead of causing the list to be rewritten.